**The Claude Fable 5.1 to 5.2 migration in brief**

Migration from Claude Fable 5.1 to Claude Fable 5.2 is largely drop-in for Messages API code. The API surface, always-on adaptive thinking, the restriction on forced tool choice and the data retention requirement are unchanged. Four differences can break code. A failed prefix check, which catches edits to earlier turns, returns a 400 error. Claude Fable 5.1 can't read thinking blocks from Claude Fable 5.2. The `computer_20251124` tool returns a 400 error everywhere except Amazon Bedrock. With the advisor tool (beta), a Claude Fable 5.2 executor accepts only Claude Fable 5.2 or Claude Mythos 5.2 as its advisor.